### `Timed out after 60s waiting for AWS` in Claude Code's Bedrock setup wizard

Claude Code's setup wizard for Amazon Bedrock shows this error during credential verification:

```text
Timed out after 60s waiting for AWS. Check your network and proxy settings; if a credential helper needs longer to prompt you, raise CLAUDE_CODE_AWS_CHAIN_RESOLVE_TIMEOUT_MS.
```

It means that one of the wizard's calls to AWS, such as the credential lookup or the identity check, was still unfinished when the time limit ran out. The wizard gives up waiting and fails the verification step. The figure printed in the message is your current limit: 60 seconds by default, or whatever value you set in `CLAUDE_CODE_AWS_CHAIN_RESOLVE_TIMEOUT_MS`.